The Meeting SDK Web 5-Minute Preflight Runbook, part of the partner-built Zoom plugin for Claude, carries a warning about naming: "SDK/API names can drift by version; validate current names against docs/raw-docs before release." The docs are Zoom's official pages, such as https://developers.zoom.us/docs/meeting-sdk/web/, and the raw docs are in-repo folders such as `raw-docs/developers.zoom.us/docs/meeting-sdk/web/`. The runbook times this check for before a release.